Before her team adopts a build-monitoring agent, engineering manager Ingrid asks what tells it to report problems without filing tickets itself. The agent follows the Claude Cookbook's observability notebook (September 12, 2025), which pairs the Python Claude Agent SDK and `claude-opus-5-5` with the GitHub MCP (Model Context Protocol) server. There, the read-only scope is written in the prompt, whose last line is: "Do not create issues or PRs - this is a read-only analysis."

The tool settings in `ClaudeAgentOptions` do not express that scope:

```python
allowed_tools=["mcp__github"],
disallowed_tools=["Bash", "Agent", "WebSearch", "WebFetch"],
```

`allowed_tools` names the GitHub server and controls only permission prompting. `disallowed_tools`, the option that actually restricts tools, lists those four and no GitHub tool. The server's 100-plus tools include managing issues and pull requests, so Ingrid's team keeps that sentence in its analysis prompts.